Wedding invitations should only go to guests the couple has confirmed, and a planner's Go app lets Claude send them. The developer needs the confirmation to come strictly before sending.

The Claude API Go SDK's beta tool runner always runs requested tools, so the check opens the handler itself:

```go
type SendEmailInput struct {
    To string `json:"to" jsonschema:"required"`
}

sendEmailTool, err := toolrunner.NewBetaToolFromJSONSchema("send_email", "Send an email",
    func(ctx context.Context, input SendEmailInput) (anthropic.BetaToolResultBlockParamContentUnion, error) {
        if !approved(input.To) {
            return anthropic.BetaToolResultBlockParamContentUnion{}, fmt.Errorf("denied by the user: %s", input.To)
        }
        if err := sendEmail(input.To); err != nil {
            return anthropic.BetaToolResultBlockParamContentUnion{}, err
        }
        return anthropic.BetaToolResultBlockParamContentUnion{
            OfText: &anthropic.BetaTextBlockParam{Text: "sent to " + input.To},
        }, nil
    },
)
```

`NewBetaToolFromJSONSchema` generates the schema from the struct tags, while `approved` and `sendEmail` are the app's own functions. A refusal returns an empty union plus an error, which Claude receives as a `tool_result` with `is_error: true`, and no invitation leaves. Handlers for one turn run concurrently, so `approved` must be safe in parallel. `MaxIterations` stays set to bound the loop.